Three small tools support a drone-racing league: a Rust program that writes crash reports, a maintenance script using the `ant` CLI, and a PHP results page that reaches Claude through Microsoft Foundry. The volunteer in charge hopes to add automatic backup models for declined requests to all three.

The client-side refusal fallback middleware, a beta feature, helps none of them. The Rust SDK and the `ant` CLI don't include it. PHP does have `RefusalFallbackMiddleware`, but it handles only Create a Message calls made through the beta namespace, and the PHP clients for Microsoft Foundry and for Amazon Bedrock (`bedrock-mantle`) have no such namespace.

On those PHP clients the retry is written by hand: check the response for `stop_reason: "refusal"` and resend the request to another model.